**The "different conversation" 400 comes back a few turns after I clear it**

*My agent loop on Claude Sonnet 5.6 swaps its tool list every turn and rewrites the system prompt with progress notes. I strip thinking blocks on error, it works, then it breaks again. Why?*

Stripping blocks, or sending the beta `prefix_mismatch_behavior: "drop_block"`, only recovers the failed request. The Claude API's history-editing check rejects a thinking block when the system prompt, tool list or an earlier message changed after it was produced, and your loop changes two of those on every turn.

The lasting fix is in the harness, the code that assembles your requests. Once thinking blocks exist in a conversation, leave the system prompt, the tools and the earlier messages as they were.